With a deadline at five o'clock, an account manager asks why machining hours from the freshly generated part model are missing from the quote. The estimator has not yet reviewed the model.

The claude-for-manufacturing plugin emits every geometry estimate, its internal description of how a part would be made, in this state:

```yaml
approval:
  status: draft
  by: null
  at: null
  note: null
```

While `approval.status` is `draft`, the `quote-build` skill blocks rung 3 of its hours ladder for that line, so hours derived from an unconfirmed model do not reach a quote. Only the estimator moves the status, at the review called Gate 3. One exception exists: the estimator can say in the run that the hours should be used anyway. The internal sheet then records who said so and that the model was unconfirmed.